**The `effort` field on `SDKSystemMessage`**

`effort` is an optional field on `SDKSystemMessage`, the `system`/`init` message of the Claude Agent SDK for TypeScript. Version 0.3.234 added it. The field holds the session's applied effort level, or `null` when no effort level is sent. It is set on Remote Control bridge init frames. Since the field is optional, consuming code has to allow for it being absent as well as `null`.